**List Vaults with curl on the Claude API**

List Vaults, a beta endpoint, can be called on the Claude API with a single curl command against `https://api.anthropic.com/v1/vaults`. The command sends three headers: the version `2026-10-21`, the beta value `managed-agents-2026-04-01`, and an `Authorization` header with the API key as a bearer token. It returns the first page of vaults.

```bash
curl https://api.anthropic.com/v1/vaults \
    -H 'anthropic-version: 2026-10-21' \
    -H 'anthropic-beta: managed-agents-2026-04-01' \
    -H "Authorization: Bearer $ANTHROPIC_API_KEY"
```